**Why `pip` behaves differently on a Linux workstation**

A research lab runs Claude Desktop on 3P on Macs, Windows PCs and Linux workstations. When Claude runs `pip` in a task, the Macs and PCs go through the proxy, and the lab's sysadmin sees the Linux machines connect straight out.

Those commands run in the sandboxed shell, the isolated environment for commands in tasks. On macOS and Windows, it follows the pinned key (`egressProxyUrl` or `egressProxyPacUrl`, Claude Desktop 1.44121.1 or later) if one is set, and otherwise the OS proxy settings. A pinned PAC (proxy auto-configuration) script is evaluated per request inside the sandbox, as long as the sandbox has its copy. The shell skips SOCKS proxies.

On Linux, sandboxed commands use no proxy and connect directly, so pinning a key won't change them. `allowedEgressHosts` still applies inside the sandbox on every platform, which lets him limit the hosts those commands reach.